Marek can see his personal repositories in the picker, but none of his employer's private ones. He is a data engineer whose company's GitHub organization requires single sign-on, and he wants Claude to update pipeline code across several of those repositories.

This is an SSO step in Claude Code's Projects, the public beta on Pro, Max, Ultra, Team, and Enterprise plans where Claude runs related tasks as parallel threads. If a GitHub organization enforces SAML SSO, you first sign in to that organization with SSO on GitHub, and then reconnect GitHub to Claude. Until Marek has done both, the organization's private repositories appear neither in the **New project** dialog nor in **Project settings > Environment**. The Claude GitHub App must also be installed and granted those repositories, which is a separate setup step.